A junior developer on a Team plan has reached her limit and has no billing access. She is drafting a chat message asking whoever is in charge to let her keep working.

Claude Code can send that request. When a Team or Enterprise member without billing access types `/usage-credits` in a foreground terminal session, Claude Code can ask for confirmation and then send a request to the organization's admins. Versions before v2.1.211 sent it with no confirmation step.

If she runs the command again while the request is waiting on an admin, Claude Code says one has already been sent and creates no duplicate. Once an admin dismisses the request, running `/usage-credits` sends a fresh one. Before v2.1.222, a dismissed request blocked new ones as well.